During testing of an event-ticketing platform's webhook receiver, two things puzzle the developer. A venue's status sometimes looks further along than the notification suggested, and one follow-up lookup returns 404.

Both outcomes are normal for `user_profile.program_status_updated`, the Claude Platform organization webhook event that signals a possible change in a customer's Enterprise Frontier Safeguards (EFS) status. The event is a prompt to look. For each one, the receiver reads `data.user_profile_id`, retrieves the user profile with that ID, and acts on the `programs.efs` value it finds there (`Programs.Efs` in C# and Go). That status can be newer than the event, which explains the first puzzle.

The 404 has a specific meaning too. When the retrieval of the named user profile returns a 404 error, that venue's user profile was deleted.